**Two rounds with the same analyst**

A freelance consultant, Daniel, audits client codebases with a Claude Agent SDK script. Round one has a helper agent map the code. After a call with the client, he wants round two to question that same helper.

He needs to resume a subagent, which is a separate agent instance that keeps its full conversation history when resumed. Doing it from code takes three steps:

1. During the first query, extract `session_id` from the messages.
2. Parse `agentId` from the text of the Agent tool result, where it appears as `agentId: <id>`.
3. In the second query, pass the session ID as the `resume` option and include the agent ID in the prompt.

The option is written `resume: sessionId` in TypeScript and `resume=session_id` in Python's `ClaudeAgentOptions`. Daniel should use a custom agent or `general-purpose`, since the built-in `Explore` and `Plan` agents can omit the ID.